**I lost the `slch_` ID for one of our Slack channels. How do I get it back from the Claude Tag API?**

Look it up with the IDs that Slack itself uses. The Claude Tag API (beta, for Claude Enterprise organizations) accepts Slack's workspace ID and channel ID as query parameters on the channel list request:

```bash
curl \
  "https://api.anthropic.com/v1/organizations/claude_tag/slack_channels?slack_workspace_id=T01ABCD2EFG&slack_channel_id=C05HJKL6MNP" \
  -H "x-api-key: $ANTHROPIC_API_KEY" \
  -H "anthropic-version: 2026-10-21" \
  -H "anthropic-beta: experimental-claude-tag-2026-10-21"
```

Swap in your own `T…` and `C…` values, which appear in the channel's address when Slack is open in a browser. The matching channel comes back in `data`, and its `id` is the value you were missing. An empty `data` tells you that the channel hasn't been set up for Claude Tag. The key needs the `read:claude_tag` scope, since this is a `GET` request.